Under `.claude/hillclimb/<flow>/`, a new eval for a Claude-powered app writes its results to `baseline/` by default. If a hillclimb loop is run later, it adds sibling directories under the same parent:

```
.claude/hillclimb/<flow>/baseline/
.claude/hillclimb/<flow>/v1/
.claude/hillclimb/<flow>/v2/
```

The layout is a default for starting fresh. An existing layout can stay, as long as each case carries its full transcript, `usage`, cost and grade from the same model call.